Instructors at a yoga-booking platform would rather tune Claude in their scheduling Slack channel by hand, and they want its attached Bundle left alone too. The developer needs both out of Terraform without losing either.

Deleting the blocks is the wrong move. For Claude Tag (whose API is in beta, Claude Enterprise organizations only), destroying the channel resource removes the channel with its sessions and memory, and destroying a Bundle target, the resource that attaches a Bundle to a channel or workspace, detaches the Bundle.

Two routes keep them in place while Terraform lets go. One is a `removed` block. The other is running `terraform state rm` first and deleting the resource block afterward, in that order. The channel's `deletion_protection` argument stops neither route, so it can stay `true` throughout.